**MIT and Apache entries in the PDF skill's license list**

Anyone checking license terms in the advanced reference of Anthropic's PDF skill (anthropics/skills on GitHub, file `skills/pdf/REFERENCE.md`) will find the MIT License named twice and the plain Apache License named twice. One MIT entry is pdfplumber, and the other is pdf-lib, the JavaScript library for creating and modifying PDFs. One Apache entry is qpdf, and the other, according to that list, is pdfjs-dist.